Thinking, a Claude model's earlier reasoning, is usually unreadable to a fallback model. On the Claude API, fallback sends a request to another model after a safety classifier refuses it on the first one. The answer then comes from that second model, which might be less capable, and in most cases it can't read what the first model reasoned through.